The bootstrap script for a dog-walking marketplace ends with an empty `AGENT_ID` variable and a failure status. Before hitting retry, the developer looks at the line and finds `idd` where `id` belongs.

```bash
AGENT_ID=$(ant beta:agents create \
  --name "My Agent" \
  --model '{id: claude-opus-5-6}' \
  --transform idd --raw-output)
```

Here the `ant` CLI, the Claude API's command-line tool, had already sent the request when it tried to apply `--transform`, a GJSON path that filters the response. A path that matches nothing in a response body makes the command exit with code 1 and leaves stdout empty, which explains the blank variable. The agent (a beta resource) was still created, and the same holds for commands that change a resource. Both the error and the response body are printed to stderr, so the developer can read the new agent's ID there and skip a second create.